**Tempted to send our in-app chat requests through batch to get half price. How long would users wait?**

There is no promised wait short enough to build a chat feature on. Claude API batch results arrive asynchronously within 24 hours, and that window is an expiry, not an SLA (a service-level commitment on delivery time). Treat the 24 hours as the point at which the batch expires, and don't read it as a delivery promise.

Keep user-facing work such as in-app chat synchronous. The 50% batch discount belongs to unattended work where nobody is waiting on the reply, such as evaluation runs, backfills and scheduled jobs.